# Administering SSH remote sessions in Claude Desktop

An SSH remote session is a Claude Desktop Code session that runs on another machine, the host, which the app reaches over SSH. Once an administrator has turned these sessions on, three further kinds of control become available: handing users ready-made connections, deciding where their Code sessions run, and limiting which files they download from a host.

Ready-made connections come from the `sshConfigs` key, a list of named SSH connections. The administrator adds it to the Claude Desktop configuration that is delivered to devices, and each user then finds the connections in the environment picker. There is one exception to that placement: if users applied the configuration locally, `sshConfigs` goes in Claude Code's managed settings.

A new connection shows up after the user quits and reopens Claude Desktop. It is listed by its name under **Other machines**. Releases before Claude Desktop 19.28495.1 list it under **SSH**.

Connections supplied this way are managed connections. Inside the app, a user can add connections of their own but can't edit or delete a managed one. That protection has a limit: if the user's own Claude Code settings contain a connection with the same `id`, it replaces the managed one.

Opening files from a host brings up one more setting. In Claude Desktop 19.56994.0 or later, most HTML files open as a preview by default, which means that a page's scripts run as soon as the user opens the file. An administrator who doesn't want that in SSH remote sessions sets `disableRemotePreviewScripts` to `true` on the device, as a key in Claude Code managed settings. Adding it calls for care, because new Claude Code managed settings can replace Claude Desktop's policy, including the sandbox.